Order matters when a Kubernetes deployment of self-hosted Claude Managed Agents gains a proxy for its sandboxes' internet traffic:

1. Build and push the image from `kubernetes/egress/Dockerfile`, tagged `$REGISTRY/cma-egress:$TAG`.
2. Create the certificate authority and gateway key.
3. Remove earlier sessions' sandboxes.
4. Turn on the server's side.
5. Turn on the sandboxes' side.

Step 3 cannot be undone: the `/workspace` files of all sessions are deleted for good, so save copies of needed files ahead of it. The proxy that these steps install is the egress gateway, `cma-egress`.